**How large an upload can be**

Tomas maintains a bundle of reference tables and writing guidance for a water utility's engineers. It has grown to 12 MB zipped, and he needs to know whether his administrator can still upload it.

The **Plugins** card in Claude for Government, under **Settings > Config**, applies three limits:

- A skill or a single plugin package can be up to 10 MB.
- A marketplace archive, a zip holding several plugins, can be up to 15 MB.
- A plugin package can hold up to 50 MB of uncompressed content, whether it is uploaded on its own or inside a marketplace archive.

As a single plugin package, Tomas's 12 MB zip is over the 10 MB limit. After trimming it, he should also check the unzipped size, because text that compresses well can still exceed 50 MB uncompressed.